**Ending Claude's access**

A reliability engineer connected Claude to her company's service records for a project reviewing past equipment failures. The review is finished, and she wants to remove the link but is not sure where the control lives.

The control is in Motherboard, the service knowledge platform for field service teams that holds those records. A user can disconnect the Motherboard connector for Claude at any time by going to Settings > Connected agents in Motherboard. She opens Motherboard, goes to Settings, chooses Connected agents, and disconnects there. Because disconnection is available at any time, she can do it the day the review ends. If she wants the connection again later, connecting takes the company's Motherboard workspace name and a sign-in with her Motherboard account.